An estimated input bill of about $9.20 fell to about $2.85, a 69% reduction, for one job that had Claude write a situating context for each of 737 code chunks drawn from 9 codebases. The usage totals showed 2,267,069 tokens read from cache, equal to 61.83% of all input tokens. These figures describe a single ingestion run in the Claude Cookbook's contextual retrieval guide of September 13, 2024, and the feature behind the saving was prompt caching of the full documents.